**Q: My understanding is that I can skip parts of the Claude for Manufacturing setup, say our machining data, and still finish. Correct?**

Correct. The plugin's onboarding skill has the rule "Setup never blocks," and every group of questions can be deferred. A deferred group goes on the gaps list, which is the list of what is still missing, and the skills that the gap limits are named beside it. The run still completes. If you defer machining data, you finish setup with that group on the gaps list and a note of which skills it limits. The gaps list comes in Step 11, along with the profile and the config page.